`stream.Err()` reports the error, if any, on a Claude Messages API stream in the Anthropic Go SDK. It belongs to the stream that `client.Messages.NewStreaming` returns, and it is called once the `stream.Next()` loop over the events has ended. A non-nil value is handled like any Go error, here with `log.Fatal`.

```go
stream := client.Messages.NewStreaming(ctx, params)
defer stream.Close()
for stream.Next() {
    _ = stream.Current()
}
if err := stream.Err(); err != nil {
    log.Fatal(err)
}
```